A desktop note-taking tool shows a status bar while Claude drafts a summary. Its C# developer wants the bar to change when the reply begins, while content is arriving and when everything ends, so he has to tell one kind of streamed event from another.

In the Claude API C# SDK, every item in a stream is a `RawMessageStreamEvent`, and its TryPick methods test which kind of event it holds. There are six:

- `TryPickStart`
- `TryPickDelta`
- `TryPickStop`
- `TryPickContentBlockStart`
- `TryPickContentBlockDelta`
- `TryPickContentBlockStop`

The names drop the `Message` and `Raw` prefixes, which is why the message-level methods are simply `TryPickStart`, `TryPickDelta` and `TryPickStop`. The status bar can use `TryPickStart` for the beginning of the message, `TryPickContentBlockDelta` for incoming content and `TryPickStop` for the end.